After the three identical closing tasks, a late round still has room for many questions, and a geometer following the run asks what fills them. In an escalated wave of `/math-proof:siege`, a math-proof plugin skill, the remaining queries also target the missing statement, the one step the proof lacks. Each is self-contained and is either another byte-for-byte copy of the closing task or genuinely different from it. A different query can take one of four forms. It may attack by a named approach absent from the summary's 'Tried so far' list, which the worker may leave if it says why. It may continue a listed approach from its partial result, spliced in. It may pose the hardest single step of the judge's sketch as a self-contained claim. Or it may present an obstruction a result file raised, to overcome or sharpen into a counterexample.